# Troubleshooting: Claude Code startup on Amazon Bedrock and Google Cloud's Agent Platform

**Requests pass through an LLM gateway, and Claude Code's own cloud authentication step isn't wanted.**

Each provider has its own environment variable for skipping that step. For Amazon Bedrock Mantle, `CLAUDE_CODE_SKIP_MANTLE_AUTH` skips AWS authentication. For Google Cloud's Agent Platform, `CLAUDE_CODE_SKIP_VERTEX_AUTH` skips Google authentication. Check that the variable matches the provider, because plain Amazon Bedrock uses a separate one, `CLAUDE_CODE_SKIP_BEDROCK_AUTH`.

**The account was just given access to a model, but Claude Code may be working from an earlier finding.**

On Amazon Bedrock and on Google Cloud's Agent Platform, Claude Code runs model checks at startup. When a check finds that your account can't invoke a model, Claude Code remembers that on the local machine for up to a day. To turn the memory off, set `CLAUDE_CODE_SKIP_MODEL_ACCESS_MEMORY` to `1`, which requires Claude Code v2.1.285 or later:

```bash
export CLAUDE_CODE_SKIP_MODEL_ACCESS_MEMORY=1
claude
```

**A program reading `stream-json` output sees no explanation when Claude Code won't start.**

Certain startup failures finish with a message on stderr and nothing else, so a consumer that parses only the JSON stream never learns the cause. Set `CLAUDE_CODE_STARTUP_FAILURE_RESULTS=1`. A session launched with `--output-format stream-json` then writes a result message naming the reason Claude Code refused to start. The variable needs v2.1.274 or later, so confirm the installed version if the message still doesn't appear.